The universal escalation triggers in the legal-response skill of Anthropic's legal plugin are conditions that rule out a templated reply in every inquiry category. There are eight:

- potential litigation or regulatory investigation
- an inquiry from a regulator, government agency or law enforcement
- a response that could create a binding legal commitment or waiver
- potential criminal liability
- media attention involved or likely
- an unprecedented situation, with no prior handling by the team
- multiple jurisdictions with conflicting requirements
- involvement of executive leadership or board members